Before a pitch to investors, the founder of a bakery chain worries that her slides will look machine-made. She has noticed that such decks often carry a thin line beneath each heading, and she wonders whether Claude will add one.

Anthropic's pptx skill, a set of instructions for working with PowerPoint files kept in the anthropics/skills GitHub repository, forbids it. Its wording is "NEVER use accent lines under titles", and the stated reason is that "these are a hallmark of AI-generated slides". An accent line is a decorative rule drawn under a slide's title.

The skill names two replacements: whitespace or background color. On the founder's slides, a title such as her expansion plan heading would be set off by empty space around it or by the color behind it, with no line drawn underneath.